A GitHub repository mounted on a session can be the place an agent loads its Skills from. The alternative involves no repository: the Skills are attached to the agent itself, in its `skills` array. These are the two ways that Agent Skills, Claude's packages of instructions and optional resources, reach an agent in Managed Agents. The Messages API uses a different mechanism, `container.skills`.